**A minimal request that only preloads the context**

Yuki maintains a dashboard where engineers ask Claude about server logs. Her workaround for slow first answers was to send the logs early with a throwaway question, which produced a long reply nobody read.

The Claude Cookbook's speculative prompt caching example (May 15, 2025) warms the Claude API's prompt cache with a single-token call instead. Using the Anthropic Python SDK, it deep-copies the default arguments, keeps the `system` prompt, drops `max_tokens` from 4096 to 1, and sends only the context message, which is marked with `cache_control`:

```python
MODEL = "claude-sonnet-5-5"
DEFAULT_CLIENT_ARGS = {
    "system": "You are an expert systems programmer helping analyze database internals.",
    "max_tokens": 4096,
}

async def sample_one_token(client: AsyncAnthropic, messages: list):
    args = copy.deepcopy(DEFAULT_CLIENT_ARGS)
    args["max_tokens"] = 1
    await client.messages.create(messages=messages, model=MODEL, **args)
```

The copy leaves the defaults at 4096 for Yuki's real question.